An engineer at a help-desk software vendor is drafting a plan to generate an encryption key for each enterprise client and store those keys in the vendor's own cloud. One client objects that it wants the key to live in an account it owns.

Enterprise Frontier Safeguards (EFS) on Claude Platform divides the work the way the client wants. The customer creates a new key in their own cloud account, using AWS KMS, Google Cloud KMS or Azure Key Vault, and sends the key's details to the vendor. The vendor, the platform company that carries the customer's Claude traffic, registers the key with Anthropic. Anthropic then uses it to encrypt certain data at rest. The vendor needs the Organization Admin role and access to customer-managed keys, and during the beta it speaks with its Anthropic account team before registering the key.